Diagnosing a Claude API 429 comes down to two questions: what are this caller's limits, and how much quota is left? Response headers answer both. The limits themselves appear in headers matching the pattern `anthropic-ratelimit-*-limit`, and the leftover quota appears in headers matching `anthropic-ratelimit-*-remaining`. Reading the two together shows how much of a limit is still available.